The project ID is what the link form in Anthropic's Verification Portal expects for Google Cloud. Entering the project number there is the wrong choice. After you submit the ID, the portal shows a setup that a project owner runs in that project. Anthropic gains read-only access from it, covering two things: the project's basic details and its IAM policy. Once linked, the project appears in the portal's list under its project number.